The `/client-comms-log` skill in Anthropic's legal-clinic plugin (anthropics/claude-for-legal) names malpractice defense as one purpose of a client communications log. Its reasoning is that when a client claims "no one ever told me [X]," a dated entry showing otherwise answers the claim. The skill adds that clinical professors carry professional liability on the work their students do, and that contemporaneous records, meaning records made at the time of the contact, protect them.